**What are the kubectl commands for a connection check after rolling out an MCP tunnel? Claude Enterprise, Kubernetes, namespace `mcp-tunnel`.**

Two commands do it, run in bash or zsh. The first lists the gateway pods of the tunnel stack, and the second filters the log of the `tunnel-client` container for the two messages that matter.

```bash
kubectl -n mcp-tunnel get pods -l app.kubernetes.io/component=gateway
kubectl -n mcp-tunnel logs -l app.kubernetes.io/component=gateway -c tunnel-client --prefix --tail=-1 |
  grep -E "relay authenticated|at capacity"
```

You want to see `relay authenticated`, which means Anthropic accepted the tunnel's connect token, with your route names on those lines. You also want `2/2` under `READY` for every pod and no `at capacity` match. Passing this check doesn't confirm the domain or the certificate, since only a real tool call through a connector proves those.